*We run two products on Claude Sonnet 5: a background agent that takes one ticket and works alone, and an IDE pair-programmer with lots of back-and-forth. Should we expect them to behave alike, and what gets the most out of them?*

Don't assume they will match. An autonomous, asynchronous agent has a single user turn, while an interactive, synchronous one has many, and token usage and behavior can differ between the two. Three changes help maximize both performance and token efficiency in coding products on Claude Sonnet 5. Set the effort parameter, which trades intelligence against token spend, to `xhigh` or `high`. Add autonomous features, for example an auto mode. Finally, cut down how many human interactions your users have to supply.